An active certificate is one of two requirements for an MCP tunnel (research preview on Claude Platform) to be listed in the agent MCP server picker; at least one is needed. The other requirement is that the tunnel is in the session's workspace. A tunnel with no active certificate appears once you register a CA certificate, and a tunnel from another workspace appears when the session is opened in the workspace where the tunnel was created.